A team that needs to know how long its Sonnet integration will keep working should look at the retirement commitment: not sooner than September 28, 2027, for the model released on September 28, 2026. That model is Claude Sonnet 5.5. It remains available and is listed as Active (legacy). Because Claude Sonnet 5.6 has taken over as the current Sonnet model, Anthropic's advice is to consider moving from 5.5 to 5.6.